**Worked example: investigating cancellations with Claude Fable 5**

A user has a folder of last quarter's customer feedback and knows that cancellations went up. The job goes to Claude Fable 5 in Claude Cowork, Anthropic's agentic AI system for knowledge work, following advice that Anthropic published on July 16, 2026.

**The old habit.** The user could split the analysis into parts and prompt for each. Anthropic says Claude Fable 5 needs far fewer of these intermediate prompts, and that a step-by-step prompt can hold it to whatever steps its author imagined. A goal gives it room to find a better path.

**The prompt.** The user shares the folder and writes Anthropic's example request: "Here is last quarter's customer feedback. Find out why cancellations rose and what we should change." Anthropic calls this delegating the approach, which means supplying the material and the outcome while Claude chooses the method. Several routes through the folder may be reasonable, and the right one depends on what the feedback contains.

**The run.** By Anthropic's description, Claude Fable 5 reads all of the material, settles on an approach, and tests its conclusion against the feedback before reporting. Meanwhile the panel beside the conversation shows the intended plan, then the files being read and written and the tools and skills in use. If one planned step looks wrong, the user fixes it in a sentence and Claude adjusts with no restart.

**The exception.** Suppose one metric in the analysis must be calculated exactly the same way every time. The process matters there, so the user should write those steps out.